**Claude Tag as the backbone of Anthropic's CI on-call agent**

Claude Tag is the backbone of the on-call agent used by Anthropic's Continuous Integration team, according to engineer Sachin Malhotra (August 18, 2026). It holds memory across the on-call Slack channel and supplies the interface for per-turn instructions during an incident. Claude also reacts in real time to events in that channel and others. Routines, meaning the regular actions Claude takes, are scheduled in the same channel with natural language prompts like "run CI handoff every Monday at 9:00am EST."